Not everything that happens in a Claude Enterprise organization is put to a live allow-or-deny decision. The decision is made for each governed request, which is an inference request behind a user's conversation or session, and for each covered file, which is an upload within the reach of the beta file checks. An ungoverned request or an uncovered file receives no verdict at all. This real-time screening comes from Inference hooks, in which the organization's own AI security server, or its vendor's, supplies the answer.